**One request, one new session, one mounted repo**

Mounting a single GitHub repository in Claude Managed Agents (beta) takes no follow-up call, because the repository is part of the request that creates the session. The Java code nests two builders. The inner one describes the repository by URL, mount path and token. The outer one, `SessionCreateParams.builder()`, adds the existing agent, the environment, the async tools setting and the vault. The finished object is handed to `client.beta().sessions().create(...)`.

```java
var session = client.beta().sessions().create(SessionCreateParams.builder()
    .agent(agent.id())
    .environmentId(environment.id())
    .asyncTools(BetaManagedAgentsSessionAsyncToolsEnabledParams.builder().build())
    .addVaultId(vault.id())
    .addResource(BetaManagedAgentsGitHubRepositoryResourceParams.builder()
        .url("https://github.com/org/repo")
        .mountPath("/workspace/repo")
        .authorizationToken("ghp_your_github_token")
        .build())
    .build());
```